**What is AdisInsight in the Claude marketplace, and how do I get it?**

AdisInsight is a connector listed in the Claude marketplace on claude.com, with the tagline "Pharmaceutical drug & clinical trial intelligence." It is powered by Springer Nature. You install it from its listing page by following the "Add to Claude" link, which opens in a new tab. The listing describes what Claude can then do with the data: search drug pipelines, find clinical trials, analyze company portfolios, generate interactive charts, and open detailed drug profiles.